CPU use on a map-tile company's build host stays at full load well after the team halted its tile-rendering agent. The agent had started a renderer in the background, and the team runs its worker directly on the host.

Two separate rules apply on a self-hosted Claude Managed Agents server. For running commands, the release's sandbox images usually end them at once when the agent is paused, or within about 30 seconds if the worker still responds. Other workers can finish those commands. Background processes run until the session's container or pod ends, and when a worker runs outside a container or pod, as here, they can keep running after the worker itself ends.

In both cases the action is to stop the sandbox. For commands that were running, the team also checks whether the last tool calls took effect.